Before approving a bigger API bill, an engineering manager named Lucas wants measured numbers on how much quicker his Opus 5.5 agent could get without changing models. The option under review is fast mode on the Claude API, which runs Opus 5.5 with a faster inference configuration.

The Claude Cookbook's latency eval, published November 2, 2026, compared fast mode with standard Opus 5.5 at low, medium and high effort, the setting for how thorough the model is. At every effort, fast mode cut median (p50) and 90th-percentile (p90) task latency by 53% to 59%. Accuracy did not change significantly, and the cost per task about doubled. At medium effort, p50 went from 6.2s to 2.8s and cost went from $0.0377 to $0.0766 per task.

Those figures came from one insurance desk agent, and latency changes with service conditions, so Lucas should repeat the comparison on his own tasks.